The Dealpuffin plugin, according to its Claude marketplace listing, "helps Claude find and claim real SaaS promo codes". SaaS stands for software as a service. The listing says this work is done through two components: the Dealpuffin skill and a remote MCP server, meaning a server that exposes tools to Claude over the Model Context Protocol.